**Secret and key stores in a cloud identity entry**

AWS Secrets Manager, AWS Systems Manager, AWS KMS, Google Cloud Secret Manager, Parameter Manager, and Cloud KMS are examples of secret and key stores. None of them belongs in the `allowed_hosts` list of an `aws_credentials` or `gcp_access_token` entry on Claude Code's self-hosted Agent Proxy. Calls through those entries run as the proxy's cloud identity, so a session could read the proxy's cloud secrets. Setting the `SELF_HOSTED_AGENT_PROXY_BLOCK_DANGEROUS_CLOUD_CALLS` environment variable, which blocks risky calls on a best-effort basis, doesn't lift this restriction.